**Where to see the cache minutes left in Claude Code for VS Code**

If no clock icon is visible while the prompt cache counts down in the Claude Code VS Code extension, hover over the model name in the prompt box to read the remaining minutes. Those minutes disappear until the next response after a change to the model, effort level, thinking, or fast mode, although the countdown keeps going. This is the behavior when **New Look** is on. A value like **12m** displayed on the icon itself means the New Look setting is off.